Version 1 of five Anthropic TypeScript packages needs v1 of `@anthropic-ai/sdk`: `@anthropic-ai/bedrock-sdk`, `@anthropic-ai/vertex-sdk`, `@anthropic-ai/foundry-sdk`, `@anthropic-ai/aws-sdk` and `@anthropic-ai/google-cloud-sdk`. Their earlier versions need an SDK below 1. When `@anthropic-ai/sdk` goes to 1.0.0 for Claude API version `2026-10-21`, take any of these that the project uses to v1 alongside it, or the package manager adds a second, older SDK copy. Bedrock calls to Claude 4.6 or lower models should keep their current SDK version.